**Q: I'm new to Claude Code. Halfway through a session my remote tool server stopped working and says I have to sign in again. I already signed in earlier. What do I do?**

The message you saw looks like this:

```text
MCP server "<name>" needs you to sign in again (run /mcp to re-authenticate)
```

A remote MCP (Model Context Protocol) server rejected your credential on a tool call in the middle of the session, for example because the sign-in or token expired. This wording appears for servers that you sign in to from Claude Code, and that includes claude.ai connectors.

Run `/mcp`, select the server named in the message, and sign in again from its menu.